While tidying his team's shared Claude Code configuration, Ruben finds an old entry that a former colleague added to give long builds more time. He doubles the number and sees no difference.

```json
{
  "env": {
    "CLAUDE_SUBAGENT_BG_SHELL_MAX_MS": "7200000"
  }
}
```

The entry does nothing on current versions. `CLAUDE_SUBAGENT_BG_SHELL_MAX_MS` was removed in Claude Code v2.1.260 and is now a no-op, meaning that no value has any effect. Before that release, it capped how long a background shell command started by a subagent could run. The value was in milliseconds, and the default was 60 minutes, so the colleague's `7200000` raised the cap to two hours.

If everyone on the team runs v2.1.260 or later, Ruben can delete the line from the `env` block. On those versions, Claude Code's background command lifetime rules determine how long such commands run.